**How many commands before subdirectories make sense**

About 15 commands is the dividing line that Anthropic's plugin-dev plugin draws, in its command-development skill, for laying out Claude Code slash command files. With 5-15 commands and no obvious groupings, files such as `build.md`, `test.md` and `deploy.md` sit side by side in `.claude/commands/`, an arrangement called the flat structure. Once a project has 15+ commands that fall into clear categories, the advice shifts to subdirectories such as `ci/`, `git/` and `docs/`, known as the namespaced structure.